Section 8 (Notification) of the Claude for Legal Individual Contributor License Agreement v2.2 is a single sentence: "You agree to notify the Company of any facts or circumstances of which you become aware that would make these representations inaccurate in any respect." The Company is Anthropic, PBC, which owns and manages the Claude for Legal project. Representations in the agreement include that the contributor is legally entitled to grant the license (section 4) and that each Contribution is the contributor's original creation (section 5).